**`clear_tool_uses_20250919` exempts async calls permanently**

`clear_tool_uses_20250919` is the tool result clearing edit in context editing, a feature that the Claude Messages API supports together with async tools. Its reach stops at async calls. Each async call stays in place, along with all of its results. The exemption doesn't expire when the work is over: a call that has ended keeps its results in the prompt just as a running one does.